A frontend developer's history viewer crashes on one entry. The request succeeded, yet the text, the path, the size and the hash are all empty. He had written his code to expect an error whenever an entry could not be shown.

That entry is probably a redacted memory version. A memory version is one recorded change in a memory's history. With the Claude API's beta Retrieve a Memory Version endpoint, fetching a redacted version does not fail. The call succeeds, and four fields are set to `null`: `content`, `path`, `content_size_bytes` and `content_sha256`.

The way to tell is the `redacted_at` field, which shows whether a version was redacted. His viewer should check `redacted_at` first and display a "redacted" label instead of trying to render the missing content.